`STREAM_CLOSE_RESP` is the reply a backend should expect after it asks Zoom RTMS to close a stream. According to the RTMS connection reference in the Zoom plugin, part of Anthropic's knowledge-work-plugins repository, the backend first sends `STREAM_CLOSE_REQ` on the signaling socket, the WebSocket used for control messages. The response arrives next, and normal connection shutdown and cleanup follow it.